An engineering manager, Bertrand, is estimating how many approvals his team's two MCP transport ideas will need. One adds an optional capability to the specification. The other would break existing implementations. A teammate also suggests that the group take on a new topic area altogether.

The MCP Transports Working Group's charter sets a different path for each. An additive spec change needs WG consensus, followed by Core Maintainer approval. A breaking or fundamental spec change needs WG consensus, then Core Maintainer approval plus wider review. Expanding the group's scope requires Core Maintainer approval.

So Bertrand plans two stages for the optional capability and adds wider review for the breaking idea. Agreement inside the working group is not enough to change the specification in either case. After consensus, the solution is presented to Core Maintainers as an SEP through the SEP process.